**Q: I'm estimating token usage for an app that sends screenshots to Claude on Vertex AI. How does a picture turn into tokens? Is it based on file size?**

It depends on the pixel dimensions. According to the Claude Academy course on Claude with Google Cloud's Vertex AI, each image counts as tokens by this formula:

```
tokens = ⌈width / 28⌉ × ⌈height / 28⌉
```

The ⌈ ⌉ brackets mean rounding up to the next whole number. Divide the width by 28 and round up, do the same for the height, then multiply the two results. A 560 × 280 image gives 20 × 10 = 200 tokens. A 1000 × 1000 image gives 36 × 36 = 1,296 tokens, since 1000 / 28 is about 35.7 and rounds up to 36. Apply the formula to each image in the request.